Sometimes a sign-in script or a host application has already fetched a Microsoft Entra ID access token for your Microsoft Foundry resource before Claude Code starts. Claude Code can use that token directly, attaching it to each request in the `Authorization: Bearer` header. To pass it in, set the token in the environment, shown here in PowerShell:

```powershell
$env:ANTHROPIC_FOUNDRY_AUTH_TOKEN = "your-entra-access-token"
```

This is bearer token authentication, and its variable is `ANTHROPIC_FOUNDRY_AUTH_TOKEN`.